A support lead named Tomas was told he could now set up Claude for his team's Slack channel, yet the extra settings never showed up for him. The Owner who delegated the job checks and finds a label beside his name.

In Claude Tag, this delegation is the channel manager role, which lets a person configure assigned channels. On the channel's page in admin settings, the list behind **Add managers** shows **Not in effect** for directly added people whose access level doesn't support the role. The role works only on the **Custom roles** access level, so the Owner changes Tomas's level to **Custom roles** on the Members page.

One exception applies. If an identity provider manages access levels, the level can't be changed on the Members page. The Owner then puts Tomas in an identity provider group and maps that group to **Custom roles**.